Tomasz maintains build tooling for a small game studio, and half of his team works on Windows laptops. He wants everyone to see the same summary bar at the bottom of Claude Code, but he isn't sure which shell will run the command on each machine.

That bar is the Claude Code status line, which runs a shell command set in the `statusLine` setting. On Windows, the shell depends on what is installed. Claude Code runs the command through Git Bash when Git Bash is installed, and through PowerShell when Git Bash is absent.

Since his teammates' machines differ, Tomasz can pick a command that works under both routes. Invoking a PowerShell script through `powershell` does that:

```json
{
  "statusLine": {
    "type": "command",
    "command": "powershell -NoProfile -File C:/Users/username/.claude/statusline.ps1"
  }
}
```

The path uses forward slashes because Git Bash treats unquoted backslashes as escape characters.